**Q: New study coordinator here, and the safety and oversight acronyms are blurring together. What do AE, UP, ISM and the rest stand for in the anthropics/healthcare protocol template?**

The abbreviation list (10.3) in the clinical trial protocol template from Anthropic's anthropics/healthcare repository spells them out. For events and problems, AE is Adverse Event, SAE is Serious Adverse Event, UP is Unanticipated Problem and DRE is Disease-Related Event. For safety monitoring, DSMB is Data Safety Monitoring Board, SMC is Safety Monitoring Committee and ISM is Independent Safety Monitor. For oversight bodies, IRB is Institutional Review Board, EC is Ethics Committee and OHRP is Office for Human Research Protections. The template says each protocol should tailor this list to the abbreviations it uses.